**Catalogs and operational records in the agri-mcp.tcit.cl connector: a comparison**

The create tools of agri-mcp.tcit.cl, the connector that lets Claude work in the AGRI farm-management platform, fall into two groups. One group adds entries to AGRI's catalogs, and the other adds operational records.

**Catalog entries.** Claude can maintain seven catalogs, and each has a create tool of its own:

| Catalog | Create tool |
|---|---|
| Cost centers | `agri_create_cost_centers` |
| Employees | `agri_create_employees` |
| Paddocks | `agri_create_paddocks` |
| Products | `agri_create_products` |
| Providers | `agri_create_providers` |
| Task types | `agri_create_task_types` |
| Warehouses | `agri_create_warehouses` |

**Operational records.** This group is larger, with ten listed create tools: `agri_create_application_orders`, `agri_create_budgets`, `agri_create_goods_issues`, `agri_create_goods_receipts`, `agri_create_harvest_tags`, `agri_create_invoices`, `agri_create_machine_tasks`, `agri_create_purchase_orders`, `agri_create_tasks` and `agri_create_watering_control`.

Several of the operational tools belong to warehouse and purchasing work. In that area Claude can check stock and adjust inventory, issue goods receipts and consumption slips, and raise and authorize purchase orders and invoices.

Some names in the two groups look alike and are easy to confuse. `agri_create_task_types` adds to the catalog of task types, whereas `agri_create_tasks` creates the tasks themselves. Likewise, `agri_create_providers` adds a provider to the catalog, while purchase orders are created with `agri_create_purchase_orders`.